To tell people apart from services in a ranking of Claude consumers, read the kind of identity from each row of the beta Usage and Cost Analytics API. Check first for a missing identity, since unattributable usage arrives as `actor: null`. Otherwise the actor is an object whose `type` field gives the kind. In the Python SDK, grouping by `actor` produces these rows:

```python
import anthropic

client = anthropic.Anthropic()

rows = client.beta.organization.analytics.usage.list(
    starting_at="2026-09-01T00:00:00Z",
    ending_at="2026-10-01T00:00:00Z",
    group_by=["actor"],
    order_by="requests",
)

for row in rows:
    if row.group.actor is None:
        print(f"unattributed: {row.usage.requests}")
    else:
        print(f"{row.group.actor}: {row.usage.requests}")
```